**Q: recalc.py in the excel-demo xlsx skill: it runs on a Mac as well as Linux, right? And does it cover every sheet?**

Yes on both counts. The `recalc.py` script that ships with the xlsx skill in the excel-demo of anthropics/claude-agent-sdk-demos works on Linux and on macOS, and it recalculates all formulas in all sheets of the workbook. It relies on LibreOffice, which the skill assumes is installed, and it sets up a LibreOffice macro automatically the first time it runs. The script also scans all cells for Excel errors such as `#REF!` and `#DIV/0!`, and it returns JSON with detailed error locations and counts.